**Our nightly inventory job does lots of GETs and also runs `validate_repository` and `validate_archive`. I assumed validation was a write, with a quota for each endpoint. Right?**

Neither part is right. In the Claude Enterprise Plugins API, marketplace validation counts as a read. Reads, meaning every `GET` endpoint plus validation, are limited to 300 requests per minute per organization.

Validation also has a tighter limit of its own: 10 requests per minute, shared across both validation endpoints. Six calls to `validate_repository` and four to `validate_archive` use up that minute's 10, and they also take 10 of your 300 reads. Both limits are checked before the request body is read.